**Q: I'm chasing down why my website won't show up in my MCP App, and the console on the Claude page has `Unrecognized Content-Security-Policy directive 'webrtc'.` I never set anything about webrtc. Is this what's blocking my site?**

Ignore it. That error, and others like it, come from Claude's own frames rather than from your site.

The messages that explain a missing embedded site are different ones. A Content Security Policy error naming `frame-src` means Claude didn't allow your origin for the view, the rendered instance of your app's UI. Errors naming `frame-ancestors` or `X-Frame-Options` concern whether your site lets itself be framed. A line that begins with `[mcp-ext-apps-host]` and names `frameDomains` reports what Claude did with the origins you declared.